`--drain-marker-file <path>` names a file that your host writes before sending `SIGTERM`, to announce a graceful drain to the Claude Code self-hosted runner. If the file exists as the drain starts, the runner reports its exit to Anthropic as a host drain instead of a plain shutdown signal. Only the report changes: the drain, including the `--drain-wait-sec` hold, proceeds as it would without the flag. Choose a path on a local filesystem that sessions can't write to. The variable is `SELF_HOSTED_RUNNER_DRAIN_MARKER_FILE`, unset by default, and v2.1.271 or later is required. Self-hosted environments are in public beta on Team and Enterprise plans.